A developer who turns on citations for retrieved content and then finds none in `agent.message` events is seeing how Claude Managed Agents works: those events carry no citations. Two more rules apply to `search_result` blocks in that product. A tool result is the only place they are accepted, unlike the Messages API, where a user message can also hold them, and every block should have `citations.enabled` set to `true`.